A prompt writer working on both a shopper-facing assistant and a seller-facing assistant wants to adjust the wording that accompanies outside content such as listings and messages. He needs to know where that wording is defined and whether it repeats with every tool result.

The reference agents in anthropics/commerce-agents wrap third-party content in a fence, which has a label and a notice. Both are constants, set per role. The shopping agent uses `STOREFRONT_FENCE` in `shopping_agent/fencing.py` (under `shopping-agent/core/`), and the merchant agent uses `MERCHANT_FENCE` in `merchant_agent/fencing.py` (under `merchant-agent/core/`). The label wraps each piece of fenced content. The notice appears only once, in the static prompt, and nothing untrusted goes into it. He therefore edits two constants, one per role, and keeps reviews, listings and other outside text out of the notice.